An appliance maker's troubleshooting bot sends the same long repair manual with every question to the Claude API. The developer throttles morning traffic by total input size, fearing 429 errors from a sudden rise, and customers end up waiting.

That throttle counts too much if the manual is in the prompt cache. The Claude API's ramp limit, which caps how fast token usage on a model can grow, treats cached input the way the input tokens per minute (ITPM) limit does:

- Tokens read from the cache (`cache_read_input_tokens`) don't count.
- Tokens written to the cache (`cache_creation_input_tokens`) count.
- Uncached input tokens (`input_tokens`) count.

With prompt caching in place, writing the manual to the cache counts toward the ramp limit, and later reads of it do not. The throttle's input measure should add only the last two fields.